If a scheduled agent job in the Claude Managed Agents beta fires but session creation is rejected, no session exists to inspect, yet the attempt still leaves a trace. Its record shows a null `session_id` together with an `error` object, whose `type` (for example `environment_archived_error`) and `message` give the reason. When the attempt works, the record names the new session in `session_id`, and webhooks or the event stream track it from there. These per-attempt records are deployment runs, recognizable by IDs that begin with `drun_`.